**Three capacity checks before a production cutover**

Before pointing a busy service at Claude Sonnet 5.6, settle three questions. Is there a Priority Tier commitment? The model doesn't support Priority Tier, so plan as though the commitment weren't there. Are there custom limits for Claude Sonnet 5.5? On the Claude API, both models share the same rate limits, custom ones included. Can all the load switch at once? Heavy traffic should migrate in stages instead, because Claude Sonnet 5.6 has a ramp limit of its own.